**`CLAUDE_CODE_ENABLE_DEPRECATED_ADVISOR`**

`CLAUDE_CODE_ENABLE_DEPRECATED_ADVISOR=1` keeps Claude Code's advisor tool usable on the Anthropic API in a session where feature-flag fetching from Anthropic is off. Without fetched flags the advisor tool is otherwise unavailable. A separate exception covers Claude Code v2.1.300 or later on Claude Platform on AWS or on Claude Models on Google Cloud (Anthropic managed), where the tool works with fetching off.

```bash
export CLAUDE_CODE_ENABLE_DEPRECATED_ADVISOR=1
claude
```